A data scientist at a utility company is about to start a heavy two-month project and needs more Claude usage than her colleagues. Her administrator, Ben, considered raising the cap for her whole seat tier and lowering it afterwards, but that would change it for other people too.

A per-user override in the Claude Enterprise Admin API targets just her. Setting one with `POST /v1/organizations/spend_limits` pins a member to a specific limit regardless of what they would otherwise inherit from a seat tier, group or the organization-wide default.

When the project ends, Ben removes it with `DELETE /v1/organizations/spend_limits/{spend_limit_id}`, which returns her to the inherited limit. Both calls need an Admin API key with the `write:spend_limits` scope. The API is in public beta for Enterprise plans with usage credits enabled.